**Q: Our Compliance API feed has an `rbac_role_grant_updated` entry for a custom role, so I've marked that capability as active. That's safe to assume, right?**

No. In `GET /v1/compliance/activities`, `rbac_role_grant_updated` means an admin either requested a capability grant for an RBAC (role-based access control) custom role or removed that grant. Note that it covers both directions, so the type name alone doesn't tell you a capability was added. It also captures only what the admin changed on the role. Whether the grant is actually in effect on the role right now is reported separately, so treat this entry as the admin's action, not as proof of the role's current capabilities.